# Choosing a `platform` value in the Anthropic Terraform provider

The Anthropic Terraform provider manages resources on a cloud platform when its `provider "anthropic"` block sets the `platform` argument. Pick the value that matches the product you run on, then supply the arguments that product requires.

**Claude Platform on AWS** uses `"aws"`. None of these four arguments can be left out:

```hcl
provider "anthropic" {
  platform       = "aws"
  aws_region     = "us-west-2"
  aws_account_id = "123456789012"
  workspace_id   = "wrkspc_01AbCdEf23GhIj"
}
```

**Claude Models on Google Cloud (Anthropic managed)** uses `"google_cloud"`. This block has three arguments, and each is required:

```hcl
provider "anthropic" {
  platform             = "google_cloud"
  google_cloud_project = "my-project-id"
  workspace_id         = "wrkspc_01AbCdEf23GhIj"
}
```

**Claude Managed Agents on Amazon Bedrock** uses `"bedrock"`. Here `workspace_id` is the one optional argument of the four shown, and `aws_region` has to be a region where Claude Managed Agents is available:

```hcl
provider "anthropic" {
  platform       = "bedrock"
  aws_region     = "us-east-1"
  aws_account_id = "123456789012"
  workspace_id   = "proj_01AbCdEf23GhIj"
}
```

Two of the three products run on AWS, so having an AWS account doesn't settle the choice. The `"aws"` and `"bedrock"` blocks share argument names, but they select different products. The rule for `workspace_id` differs too: Claude Platform on AWS requires it, while the Bedrock block can do without it. The sample IDs show a second difference, with a `wrkspc_` ID in the `"aws"` block and a `proj_` ID, which names an Amazon Bedrock project, in the `"bedrock"` block.

The values above are examples, so substitute your own region, account, project and workspace. The complete argument list is in the provider's Terraform Registry entry at `registry.terraform.io/providers/anthropics/anthropic/latest/docs`.